Substantial marketing around a launch and a finding that calls for deeper analysis are two situations that a launch review memo routes elsewhere in Anthropic's claude-for-legal repository. The first goes to the marketing-claims-review skill, and the second goes to the feature-risk-assessment skill. Both routes are specified as the last step of launch-review, the product-legal plugin's skill for reviewing a launch category by category.